**Side by side: two agents, one with the web and one without**

A team needs two Claude Managed Agents agents (beta) and creates both with Anthropic's `ant` CLI. Web access comes from the `web_fetch` and `web_search` entries in the `configs` of the built-in toolset, `agent_toolset_20260401`.

*The docs assistant* answers from internal documentation and has no use for the web, so both entries are disabled. It is defined with flags. Because `--tool` is repeatable and every use adds one array element, the toolset and a custom tool each get their own flag:

```sh
DOCS_ID=$(ant beta:agents create \
  --name "Docs Assistant" \
  --model '{id: claude-sonnet-5-6}' \
  --tool '{type: agent_toolset_20260401, default_config: {permission_policy: {type: auto}}, configs: [{name: web_fetch, enabled: false}, {name: web_search, enabled: false}]}' \
  --tool '{type: custom, name: search_docs, description: Search the docs, input_schema: {type: object, properties: {query: {type: string}}}}' \
  --transform id -r)
```

The last line saves the new ID. `--transform id` is a GJSON path that picks the `id` field from the response, and `-r` (`--raw-output`) prints that string without surrounding quotes.

*The research agent* does need the web, so both entries are `true`. Its multi-line prompt reads better as a YAML heredoc:

```sh
ant beta:agents create <<'YAML'
name: Research Agent
model: claude-opus-5-6
system: |
  You are a research assistant. Cite sources for every claim.
tools:
  - type: agent_toolset_20260401
    default_config: {permission_policy: {type: auto}}
    configs:
      - {name: web_fetch, enabled: true}
      - {name: web_search, enabled: true}
YAML
```

The quotes in `<<'YAML'` switch off shell expansion for everything up to the closing `YAML`, so the prompt arrives as written.